Schema validation and path validation answer different questions about a Claude API tool call. The first confirms that the arguments have the right fields and types. The second confirms that a file operation stays inside the project root, and only the application's own code can perform it. A `write_file` call can satisfy its schema completely while escaping the root through a symlink, an absolute location or `..` segments. For that reason the model-supplied `path` counts as untrusted model output, to be checked and refused ahead of any write.